Stelian Turner is building a saved request in his API testing tool to remove a note from his tutoring agent's memory store. The URL is filled in, but two header fields for the version and the beta flag are still blank, and he doesn't want to guess the dates.

The Claude API's beta Delete a Memory endpoint has documented example requests, and they all carry the same pair of values:

```
anthropic-version: 2026-10-21
anthropic-beta: agent-memory-2026-07-22
```

The pair appears unchanged in the examples for the Claude API at `api.anthropic.com`, for Claude Platform on AWS, and for Google Cloud (Anthropic managed); what differs among them is the URL, the credentials and, on AWS, an added `anthropic-workspace-id` header. Both headers are listed as optional for this endpoint. Stelian copies the two values so that his request matches the documented examples.